**Only deletions wait for a person**

Deleting a file needs a person's approval, while reading it, editing it or running a command on it goes ahead immediately. No permission mode on the task changes that split. An admin who expects a stricter mode to hold back edits in a task's folders should know that it won't in this case. The rule applies to runs of scheduled tasks that Claude Desktop has moved from the user's computer to the Claude Enterprise organization in the cloud.